The search step of the `fto-triage` skill, in the ip-legal plugin of Anthropic's claude-for-legal repository, begins by reading `## Available integrations` in the practice profile. If Solve Intelligence is connected, Claude is told to run a preliminary patent search across the product's technical description. It then notes the date of the search, the query used, the jurisdictions covered and any date window, such as current in-force patents or recent published applications. If a patent-research MCP is available, such as Google Patents Public Datasets or a PatSnap export, the skill says to use it.